Instant payments, real-time fraud detection and personalized services are standard features at digital-native competitors, but legacy architectures can limit what banks are able to offer in these areas. Many banks still depend on massive codebases that handle trillions in transactions each day and have difficulty with real-time processing. This assessment of the financial services industry is Anthropic's, set out in its Code Modernization Playbook.